Logs from a real-estate chat assistant show one conversation being uploaded in full on every turn, each time after a 404. The TypeScript app uses the helper for message threads, a beta Claude Messages API feature that stores a conversation briefly so that continue requests carry only new messages. When a continue request returns `thread_not_found`, the helper replays, meaning it sends the whole conversation again. If the continue request right after a replay returns `thread_not_found` once more, the API can't store that conversation. By default the helper then replays it in full on every turn. Creating the helper with `continue_unthreaded` changes this: that turn and all later ones go out without `thread`.

```typescript
const thread = client.beta.messages.thread({
  model: "claude-opus-5-6",
  max_tokens: 16000,
  unsupportedRequestBehavior: "continue_unthreaded",
});
```

Python uses `unsupported_request_behavior="continue_unthreaded"`. The TypeScript helper needs `@anthropic-ai/sdk` 1.2.0 or later.